The resumption token is what Resumable Messages, a Claude API beta enabled with the header `resumption-2026-10-08`, returns so that a paused turn can carry on in a later request. At `max_tokens` or the server timeout, the paused response holds its complete blocks in `content` and, when resuming is possible, this value in `stop_details.resumption`:

```json
{"type": "available", "token": "..."}
```

A single turn can therefore be spread over several requests, with or without streaming. Code should test for `available` explicitly, because new types can be added. Supported models include `claude-opus-5-6`, `claude-sonnet-5-6` and `claude-haiku-5-5`.